Set Up Slack Channel (`POST /v1/organizations/claude_tag/slack_channels`) in the beta Claude Tag API involves a check before a channel is set up. Claude's Slack app confirms three things with Slack: that the channel is in the workspace, that it is not archived, and that it is visible to the app. A channel that fails the confirmation returns 404.